**Handling `finish_reason: "length"` on schema requests to Claude**

`finish_reason: "length"` on a `response_format` request through the Claude API's OpenAI SDK compatibility layer signals that the JSON may be cut short or missing. On models later than Claude 5.5, it can also mean that the response does not match the schema. Discard the output and send the request again with a higher `max_tokens` or `max_completion_tokens`. A second ending of the same kind is the point to stop resending and confirm that the prompt and the schema ask for the same keys and values.